**Intermittent bug: my client sometimes records "no advice" for a consultation that clearly happened. I stop tracking it at `session.thread_status_terminated`. What am I missing?**

You are closing the record too soon. In Claude Managed Agents (beta), each advisor consultation runs in a thread named `anthropic.advisor`, and that thread's `session.thread_status_idle` and `session.thread_status_terminated` events describe the thread's state, not the delivery. The advice is a separate event, `agent.thread_message_received` on the primary thread with `from_agent_name` set to `anthropic.advisor`. It usually comes before idle and terminated, but nothing guarantees that, so it can land afterwards. Record delivery only when that message event appears, and keep accepting it after termination. A failed or interrupted consultation can also end with no advice delivered.